**New to SSH sessions in Claude Desktop. Whose account does Claude Code use once it's running on the remote machine?**

An SSH session runs Claude Code on a remote machine, and Claude Desktop handles the sign-in there: it signs Claude Code in for the person who is using Desktop. The exception is an organization that runs Desktop on a third-party provider, where Desktop doesn't perform this sign-in.

Keep this apart from the operating system account. Claude Code's process runs as the SSH user that Desktop logs in as on the remote machine, while the Claude Code sign-in is for the person at the Desktop app.